A plant manager at a packaging factory walks into the 7 a.m. meeting wanting one page that shows what was made yesterday, what stopped, what it cost and what needs deciding. The `daily-production-report` skill in the Claude for Manufacturing plugin, found in the anthropics/claude-plugins-official GitHub repository, produces that page.

The report compares output against plan by line, cell and product. It gives OEE (overall equipment effectiveness) with its three components, availability, performance and quality, always shown separately. The downtime log is ranked twice, once by minutes and once by frequency. Scrap and downtime are priced in dollars, with the rate assumption stated. The report also lists week-over-week movers and the exceptions that need a decision today, each with its impact on a commitment.